Timesheets reach a staffing agency as PDFs, and its processing assistant includes a helper script. The instructions mention it in one ambiguous line, "`analyze_form.py` handles fields," which doesn't say whether Claude should execute the file or study its code.

In an Agent Skill, the directory of `SKILL.md` instructions and scripts that Claude works from, the wording should make the intent explicit. Two phrasings cover the two cases:

* "Run `analyze_form.py` to extract fields" tells Claude to execute the script.
* "See `analyze_form.py` for the extraction algorithm" tells Claude to read it as reference.

The agency wants the field data from each timesheet, so "Run" is the right verb. Execution is the most common case and is preferred for most utility scripts because it is more reliable and efficient. "See" fits situations in which Claude needs to understand complex logic inside the file.